A pair-programming plugin's backend keeps a hand-rolled counter to guess how much quick-response capacity remains on the Claude API. The counter sees only one server's traffic and relies on a ceiling that someone typed in months ago, so 429 errors still come as a surprise.

The plugin's requests use fast mode (`speed: "fast"`), which has rate limits separate from the standard ones, and the platform reports on them in two places. To see the limits themselves, open the Rate limits page in the Claude Console at `platform.claude.com/spending/rate-limits`. To track usage against those limits, read the `anthropic-fast-*` response headers, meaning the headers whose names start with `anthropic-fast-`.

The backend can log those headers from its fast mode responses and feed them to its monitoring in place of the counter, while the Console page replaces the typed-in ceiling.